Higher user satisfaction ratings were how StudyFetch, an education company, saw response quality improve when it upgraded models. The significant rise came after a move to Claude 3 Haiku, according to Anthropic's case study. A further upgrade brought even more dramatic gains, and on testing it CEO Esan Durrani called it "the most accurate model we'd ever seen." The model he was describing was Claude 3.5 Sonnet.